**Buying, canceling, checking and managing a subscription**

Four subscription actions have tools named after them in a music industry data plugin for Claude. Buying corresponds to `buy_subscription`, canceling to `cancel_subscription`, getting the status to `get_subscription_status`, and managing to `manage_subscription`. These sit beside data tools such as `get_artist_metrics` and `search_tracks` on the Claude marketplace page for the plugin, whose name is Viberate music data.